`id`, `size_bytes` and `expires_at` are attributes of the object that `client.files.upload()` returns in the Anthropic Python SDK (0.124.0 or later, no beta header). For a Claude Files API upload, `id` is what Messages API content blocks use as `file_id`, `size_bytes` is the size in bytes, and `expires_at` is the expiry time, or `None` when none was set.

```python
import anthropic
from pathlib import Path

client = anthropic.Anthropic()
uploaded = client.files.upload(file=Path("report.pdf"))
print(uploaded.id, uploaded.size_bytes, uploaded.expires_at)
```